Trips and train watches on Indian Railways are the subject of three Claude connector tools: `list_my_trips`, `list_my_watches` and `stop_watching_train`. Preferences have a pair of their own, `get_my_preferences` and `set_my_preferences`. Two further tools are named `read_ticket_text` and `railmadad_complaint_draft`. The connector that lists all seven is RailCore, available in the Claude marketplace on claude.com.